**Q: Claude apps gateway sits behind an internal ALB. How do I get audit events to show each developer's IP rather than the load balancer's?**

Set `listen.trusted_proxies` in `gateway.yaml` to your front end's source ranges. The gateway honors the `X-Forwarded-For` header only if the TCP peer falls within that list, and it then walks the chain past trusted hops. Audit events and per-IP sign-in rate limits then record developer IPs.

```yaml
listen:
  trusted_proxies: [<your-alb-subnet-cidrs>]
```

In the AWS example, ALB nodes take addresses from their attached subnets, so you list those subnets' CIDRs. Every host in those subnets becomes a trusted proxy. Keep your corporate CIDR from overlapping them, and don't share them with untrusted workloads that could spoof client IPs through `X-Forwarded-For`.